Forty pictures of handmade mugs sit on Ingrid's laptop. Many are dim, several are tilted, and her cluttered workbench shows behind every one. She does not want to treat them one at a time.

The Claude marketplace listing for Adobe for Claude, Adobe's plugin for Claude conversations, says it can edit photos individually or in bulk. The edits it names are adjusting color and lighting, blurring or removing backgrounds, straightening images, and expanding or cropping photos. Each of Ingrid's problems has a match in that list: lighting adjustment for the dim shots, straightening for the tilted ones, and background blur or removal for the workbench. She describes the changes she wants in the conversation. Since both modes are listed, she can ask for changes across the whole set or single out one mug for its own crop.